An ack in the Hardware Buddy BLE Protocol is the reply a device sends to any command from the Claude desktop app that has a `cmd` field. Its `ack` value repeats the command name:

```json
{ "ack": "<same as cmd>", "ok": true, "n": 0 }
```

If the device could not carry out the command, it sets `ok:false` and may add `error:"..."`. The `n` field is a generic counter, for example the bytes written in the case of chunk acks, and is otherwise 0.